**Auditing a teammate's personal key in Claude's Usage and Cost Analytics API. I put its ID in `actor_ids[]` and got nothing, though the key is busy every day. Wrong filter?**

Yes. In this beta API, the actor is the identity a request is attributed to, and `actor_ids[]=apikey_...` selects only requests attributed to the key itself. A personal key acts as its linked user, so its requests carry that user as the actor. Switch to `api_key_ids[]=apikey_...`, which selects everything the key authenticated, no matter who gets the attribution.

If you also want usage that involved no API key at all, add an empty entry beside the ID:

```text
api_key_ids[]=apikey_01Rj2N8SVvo6BePZj99NhmiT&api_key_ids[]=
```

The `api_key_id` dimension applies only to Claude Console organizations.